**Total beginner here. Our project is the newer kind, one long conversation where Claude coordinates the work. Where's its ID for tagging?**

It's in the address bar. A project in claude.ai's new projects experience has an ID beginning with `chan_`, and anyone able to open the project can copy it, with no export needed. Open the project, take the part of the URL that follows `/project/`, and stop before any question mark.

The Admin API's project tag endpoints, in beta for Claude Enterprise, accept that ID in the very spot where examples pass a `claude_proj_` ID. In Python, with `project_id` holding your `chan_` ID:

```python
project_tags = client.beta.organization.apps.projects.tags.retrieve(project_id)
```

The URL method applies to the new kind only; a classic project's ID isn't the one in its URL.